**Q: Can't find any export option in Claude on my iPhone. Where is it?**

It isn't there. Neither Claude for iOS nor Claude for Android can run a data export, so you need the Claude web app or Claude Desktop.

In either of those, open Settings > Privacy and click "Export data". That starts an export of your user information and chat history, and a download link arrives by email once processing is done.

These steps apply to individual users on Free, Pro, Max, and Ultra plans. Members of a Team or Enterprise organization use the same steps, but only after an owner has enabled member exports for the organization.